A restaurant group's general manager plans to let a shift supervisor go this week. He has an outside lawyer but pays by the hour, so he wants to know when the assistant will stop him and whether it will help keep the call short.

He set up the employment-legal plugin from Anthropic's claude-for-legal repository as a non-lawyer. For such users, the cold-start-interview skill has Claude say it will pause before steps with legal consequences: signing a contract, terminating someone, sending a demand, filing something, clearing a launch or responding to a regulator.

Terminating the supervisor is on that list. At that point, Claude is to ask whether he has reviewed the decision with an attorney. It is also to put together a short brief so that the conversation with the attorney is fast.